**Reading the `mcp-proxy` log when a reload is missing**

The `mcp-proxy` log points to the fix when `TLS certificate reloaded` doesn't follow a certificate renewal on a Claude Enterprise MCP tunnel.

- **`reload cert failed` and no later reload:** the old certificate is still being served, so correct the files.
- **No failure, after `mv` or `install` on Docker Compose:** create both containers again, and they start with the new files.
- **No failure in any other case:** the proxy didn't see the files, so check that you wrote them to this install.